A build engineer, Olu, has an older in-house program that reports to a team dashboard. He set it to run automatically during Claude's coding sessions, and its requests are missing from the proxy log although inference requests are there.

Olu's program runs as a hook, one of the programs that the agent launches on the device. In Claude Desktop on 3P, the agent is the Claude Code engine that runs every session in the Claude and Code tabs. It passes `HTTPS_PROXY`, `HTTP_PROXY` and `NO_PROXY` to the programs it launches, hooks included. Passing them is all it does: a program that does not honor those variables connects directly if the network allows it.

Olu can change the program to read the three variables. For a guarantee that covers any program, the network team blocks direct egress at the firewall or secure web gateway and allows only the proxy.